At least 3 working examples per major feature is the minimum for documenting an MCP server. Beyond examples, the documentation should describe every tool and capability clearly, state which permissions and access levels are required, cover security considerations, and record rate limits along with performance characteristics. The list appears as Documentation Requirements in MCP Server Best Practices, a reference file belonging to Anthropic's mcp-builder skill.